Cataloguing a museum's archive of several thousand object records is a long job, and the developer of the agent doing it wants the model to know how much room remains, so it can plan its batches sensibly.

Context awareness is the capability that fits, and only two models have it: Claude Sonnet 4.5 and Claude Haiku 4.5. These models track their remaining context window (the working memory holding the conversation and the output) throughout a conversation. They can then manage a long-running task against the space actually left, with no need to guess at a token count. On both models the window is 200k tokens, and the Claude API updates the model on its remaining capacity after each tool call. The feature is automatic. Claude Sonnet 4.5 is retired on Anthropic-operated platforms, so there Claude Haiku 4.5 is the choice for this agent.